**Q: My plugin lives in a GitHub repo. I can put `github:acme/formatter` in the `package` field of an npm source in my Claude Code marketplace, right?**

No, Claude Code refuses that value. In a marketplace entry (a plugin's listing in the catalog Claude Code installs from), the `package` value of an `npm` source can take two forms. It can name a registry package, written as `name` or `name@version`, or it can link to a tarball file.

For a plugin kept in a git repository, use a different source type: `github`, `url`, or `git-subdir`. If you leave `github:acme/formatter` in `package`, Claude Code rejects it before fetching anything, says `it is not an http or https link`, and adds `An npm plugin source must name a registry package`.